**Our login screen is nearly black. Is there a second style sheet to download for a dark "Continue with Claude"?**

*I remember other providers shipping separate light and dark files.*

One set of CSS covers both versions of the Claude button, which is part of the Claude Platform OAuth beta. Put both classes on the element, as in `class="claude-button claude-button-dark"`. The second class goes beside the first rather than replacing it, since it only sets four color variables:

```css
.claude-button-dark {
  --claude-button-fill: #141413;
  --claude-button-fill-hover: #262624;
  --claude-button-text: #FAF9F5;
  --claude-button-border: #73726C;
}
```

That gives a `#141413` background that becomes `#262624` on hover, `#FAF9F5` words and a `#73726C` border. The Linked billing button turns dark through the same class.